**My server is a claude.ai connector on MCP revision 2025-11-25. Claude Code sends `elicitation: {}` with nothing inside. Does an empty object mean elicitation is off?**

No. The bare `elicitation: {}` capability means your server can ask the user for input mid-task, but only in form mode, where Claude Code shows a dialog with fields your server defines. URL mode, which asks the user to open a link in a browser, isn't permitted on that connection.

On protocol revisions 2025-11-25 and older, Claude Code v2.1.287 or later declares `elicitation: {form: {}, url: {}}` to stdio, `sse`, `http`, and `ws` servers in a user's Claude Code MCP configuration. Its other connections on those revisions, such as those to claude.ai connectors, get the bare declaration. Connections on revision 2026-07-28 get both modes.